Tomás keeps every client project under one `~/work` folder, which he trusted in Claude Code long ago. He clones a new agency repository there, and it includes a plugin in `.claude/skills/`. The plugin doesn't load. He tries again by running Claude Code with `-p`, with the same result.

This is a project-scope plugin: it is checked into the repository and reaches every collaborator who clones it. Since the content comes from the repository rather than from Tomás, Claude Code loads it only after the same trust check that applies to project allow rules in `.claude/settings.json`. Trusting a parent folder such as `~/work` isn't enough, and neither is running with `-p`.

Tomás has to accept the workspace trust dialog for the repository's own folder. After that the plugin can load, although its components that run code remain subject to further limits.